**What happens in Claude Code when a subagent running in the background dies on a usage limit? I assumed it just vanishes silently.**

It doesn't fail silently. A background subagent is one that runs concurrently while you keep working in the main conversation. When its run ends on an API error, for example a usage limit or a server error that keeps repeating, Claude Code marks that subagent as failed. Once it ends, Claude receives a message with two things in it: the name of the API error and the last output the subagent produced. Claude therefore knows both why the background subagent stopped and what it had written most recently.